# Sequence of an Overtime Answer in wage-hour-qa

This outline follows an overtime question through wage-hour-qa, a skill in the employment-legal plugin of the anthropics/claude-for-legal repository. Each stage is an instruction that the skill gives Claude.

**First, the footprint.** Claude reads `~/.claude/plugins/config/claude-for-legal/employment-legal/CLAUDE.md` for the jurisdictional footprint, the list of places where the organization employs people.

**Second, the jurisdiction.** A question that names no state or country leaves two paths: ask the user, or answer for the state with the most employees and note that choice. The nature of the question matters too. For one particular employee, what counts is where that person works. For a policy question, Claude picks out the footprint jurisdictions likely to be strictest on the issue and researches those.

**Third, the scope of research.** Overtime requires looking at the federal FLSA and at state law. The skill explains that daily overtime and double-time rules exist in some states though not in federal law, and it lists daily OT, double-time and alternative workweeks as items to check.

**Fourth, the operative rule.** Under the heading "Research before answering," Claude identifies the rule now in effect and supplies a pinpoint cite to the statute, regulation, wage order or case that controls. It records the effective date along with any recent amendment, indexing or litigation.

**Fifth, the answer.** The rule is written as one paragraph linked to its citation, with a flag if the call is close or the law is moving. When the state of the law cannot be confirmed, Claude is to admit the uncertainty and refer the point to an attorney for verification, leaving the unconfirmed rule unstated.